"When do I water basil?" and "Why is my whole orchard dying?" arrive at the same gardening-advice app. Its developer wrote a keyword filter that guesses which questions are hard and attaches a fixed reasoning allowance, copied from an old tutorial that used `budget_tokens`.

That tutorial described extended thinking, the manual mode on earlier Claude models in which the developer sets the amount with `budget_tokens`. Claude Sonnet 5.5 uses adaptive thinking, where the model itself decides how much to think, so the keyword filter is doing a job the model already handles.

The developer still has a lever: the effort parameter steers adaptive thinking and controls thinking depth, latency, and cost. A level is meant to be chosen for each workload, so quick care tips and in-depth plant diagnosis can each get their own. On the Claude API, Claude Sonnet 5.5 defaults to `high`.